**Let me check I've got this: for a Claude Code plugin agent, the situations that fire it get a brief mention up top and the full write-up lower down?**

Correct. The implementation workflow in plugin-dev's agent-development skill (anthropics/claude-plugins-official) says to name 2-4 trigger scenarios, written as prose, in the frontmatter `description`, the field that defines when Claude should trigger the agent. Those scenarios are then detailed in a "When to invoke" section of the agent body. The skill's minimal template shows both places:

```markdown
---
name: simple-agent
description: Use this agent when [condition]. Typical triggers include [trigger 1] and [trigger 2]. See "When to invoke" in the agent body.
model: inherit
color: blue
---

You are an agent that [does X].

## When to invoke

- **[Scenario A].** [Description.]
- **[Scenario B].** [Description.]
```